An organization that has never given Anthropic explicit permission to train on its enterprise data can expect that data not to be used for training Claude models. This is a different question from retention, which concerns whether Anthropic keeps prompts and responses. Retention is what Enterprise Frontier Safeguards (EFS), a beta for eligible organizations, addresses. On training, the rule is that Anthropic doesn't train Claude models on enterprise data without explicit permission.